Linking a user profile in Anthropic's Verification Portal creates a connection between that profile and the end customer's Anthropic organization. It is not an approval of any kind. A user profile is the Claude Platform record whose ID a platform sends on each request made for one end customer. After linking, programs that the customer's organization is approved for apply to requests carrying that ID. Cyber Verification Program access levels are the exception, since the customer must turn them on for each linked profile.